A security fix should close a vulnerability without introducing a breaking change. To that end, one autonomous defense platform resolves upstream and downstream dependencies when it produces a fix, and it keeps the automatic remediation least-invasive. This applies to validated findings, meaning those that the platform has separated from noise as true exposures. The platform belongs to Kai, a cybersecurity startup that built it to be AI-native, with Claude doing the analysis.